Is a credit purchase the only way for an individual to begin using the Claude API? Not for everyone. A person who already subscribes to Claude Ultra, for example, can claim the monthly API credits that the plan includes and get started with those instead of buying credits first. The same option is open to subscribers of Claude Max and Claude Team.